The identity team at a fisheries agency has asked Dana, a tenant administrator for Claude for Government, for "an address and a secret" so that their provider can send over users and groups. Dana isn't sure where either value comes from.

Both come from SCIM provisioning, the optional directory sync feature, in the Claude for Government web portal. Dana works in the tenant view, which covers every organization in the agency's deployment:

1. Go to **Identity and access** and open **SCIM provisioning**.
2. Copy the SCIM base URL.
3. Select **Generate token**.
4. Copy the token, and only then select **Done**.

The order of the last step matters because the token is shown only once. The base URL and the token then go into the identity provider's provisioning settings.